# Wiring live transcription into a Zoom Video SDK delegate on Windows

The partner-built Zoom plugin in the anthropics/knowledge-work-plugins GitHub repository contains a C++ example of live transcription, meaning real-time captions of speech, for the Zoom Video SDK on Windows. The example divides the work between two classes. `TranscriptionManager` wraps the SDK's transcription helper, and `MyDelegate`, which derives from `IZoomVideoSDKDelegate`, receives the SDK's callbacks and passes them along.

The delegate's constructor builds the manager and registers a lambda through `SetMessageHandler`. That lambda is the place for the application's own processing, such as saving captions to a file or analyzing them. In the example it acts only on finished captions, calling `SaveTranscript` when `msg.isFinal` is true. Transcription begins in `onSessionJoin()`.

```cpp
MyDelegate(IZoomVideoSDK* sdk) {
    m_transcription = new TranscriptionManager(sdk);
    m_transcription->SetMessageHandler([](const TranscriptionMessage& msg) {
        if (msg.isFinal) {
            SaveTranscript(msg.speakerName, msg.text);
        }
    });
}

void onSessionJoin() override {
    m_transcription->StartTranscription();
}
```

Four further overrides carry transcription events, and each is a one-line handoff to the manager. Status changes arrive in `onLiveTranscriptionStatus(ZoomVideoSDKLiveTranscriptionStatus status)` and go to `OnStatusChanged`. Captions arrive in `onLiveTranscriptionMsgInfoReceived(ILiveTranscriptionMessageInfo* info)` and go to `OnMessageReceived`. Messages in the original language, before translation, arrive in `onOriginalLanguageMsgReceived(ILiveTranscriptionMessageInfo* info)` and go to `OnOriginalLanguageReceived`. Errors arrive in `onLiveTranscriptionMsgError`, which takes two `ILiveTranscriptionLanguage*` arguments named `spoken` and `transcript`, and both are passed to `OnError`.

```cpp
void onLiveTranscriptionMsgInfoReceived(ILiveTranscriptionMessageInfo* info) override {
    m_transcription->OnMessageReceived(info);
}

void onLiveTranscriptionMsgError(ILiveTranscriptionLanguage* spoken,
                                  ILiveTranscriptionLanguage* transcript) override {
    m_transcription->OnError(spoken, transcript);
}
```